Revoking an access token sometimes ends that one token and nothing else when signing in with Claude (beta). This is the expected result for a sign-in that left out the `offline_access` scope, because such a sign-in never creates a sign-in connection, the link between person and app that `offline_access` sets up. The revocation response reflects this outcome: its `revoked_connection_ids` field comes back with no entries.